A KPI (key performance indicator) value shifts while its cause sits buried under 3 simultaneous pull requests. A user reports stale data, and hours go into finding the upstream failure. A pipeline breaks with nobody knowing the cause or the downstream impact. These three scenarios are the typical data engineering "fire drills" that Anthropic names when introducing its webinar "Claude Code for Data Engineering", which covers handing much of this reactive work to Claude.